**Q: I've heard the file retention setting is dangerous on older self-hosted Claude Managed Agents releases. Can I just fix it in the new values file when I upgrade our Kubernetes install to 0.20.0?**

No, the fix belongs on the release that's running now. On Kubernetes, 0.17.0 and earlier can delete files that a session still needs whenever `dispatcher.retentionDays` is more than `0`. Set it to `0` and apply that change to the old release before you upgrade. If Argo CD or a similar tool manages the deployment, apply the change through that tool.

Paused agents extend the precaution. If you've paused an agent on Kubernetes, leave `dispatcher.retentionDays` at `0` until that agent's sessions have run again.